A news organization has shut down the original Docker Compose server that connected Claude to its photo archive. The machine will be reused, and it holds several folders called `data` from unrelated projects.

The last step in removing a Claude Enterprise MCP tunnel install is deleting its credentials, so that a new install doesn't use the same certificate authority (CA) again. Work on the departing install only.

If the CA was moved to an added host, check that it is on that new first host before deleting anything. Then delete `data/` by its full path, which protects other directories with that name:

```bash
sudo rm -r /path/to/mcp-tunnel/data
```

Backups follow a separate condition: delete any backup of these credentials when no install uses the CA. If the newsroom's surviving host took over the CA, the backup stays.